A Claude Tag Bundle credential's ID, such as `apc_01SvpyRQK3nN6eH9uhRA7n1q`, identifies it in requests to the Claude Tag API (beta, Claude Enterprise only). The ID survives an update made through the API. It changes when a person replaces the secret in claude.ai: the credential receives a new ID, and requests with the old one return `404`. Listing the Bundle's credentials reveals the new ID.